**Q: Our storage backend rejects raw request bodies and takes only `multipart/form-data`. Are we locked out of receiving files from Claude through our connector?**

You aren't. The File Uploads and Downloads extension for MCP (`io.modelcontextprotocol/files`) has a `form` field for storage that takes nothing but `multipart/form-data`. On the upload target, which is the destination your server returns for a file on Claude's first tool call, do three things:

1. Add the extension's `form` field.
2. Set `method` to `"POST"`, since Claude otherwise sends a `PUT`.
3. List no `Content-Type` header.

The form's fields can carry the authorization and the staging place, so the URL doesn't have to. The extension is experimental, and you should expect breaking changes to it.